Opening a fresh SSH session to the host, the developer of an aquarium-supply chatbot is about to run Docker Compose commands for a rollback of self-hosted Claude Managed Agents. Her login profile exports API variables, the stack has an additional Compose file, and the project has a custom name.

Each of those calls for one preparation in that terminal:

```bash
unset ANTHROPIC_BASE_URL ANTHROPIC_API_KEY ANTHROPIC_AUTH_TOKEN
export COMPOSE_FILE=docker-compose.yml:docker-compose.egress.yml
export COMPOSE_PROJECT_NAME=aquabot
```

The `unset` line matters because Compose otherwise passes those values to the server, which uses them for model calls. `COMPOSE_FILE` is needed only when the stack uses extra Compose files, and it must list every file, including `docker-compose.yml` and any `docker-compose.override.yml`. `COMPOSE_PROJECT_NAME` is needed only when the stack has a custom project name; `aquabot` is hers. The same setup applies when she redeploys the old release and when she later restores the idle cleanup limit.